**Q: Sales is asking: does Anthropic make it clear to the customer that *they* pay, or is that on us to spell out?**

Anthropic's approval page says it. Linked billing approval on `auth.claude.com` includes a screen called **How it works**, where the person reads that their organization pays for this usage at its own rates. They click **Continue** to move past it toward the spend limit screen and the final review.

Your sales and support teams can describe it in the same terms: the customer's Claude organization covers your app's usage, priced at that organization's rates. Linked billing is part of Claude Platform OAuth, a Beta Service, so the screens can change during the beta.